The `max_retries` option in the Anthropic SDKs has a default value of 2 (`max_retries=2`). It controls the built-in retry behavior for Claude API calls: responses with status 429 or any 5xx status, which includes 500 and 529, are retried automatically with exponential backoff. One kind of 429 is beyond its help. When the usage tier's monthly spend cap has been reached, retries continue to fail until access resumes.